**Calibrated Review in the Product Counsel Plugin**

The Product Counsel Plugin, kept under `product-legal` in Anthropic's claude-for-legal GitHub repository, handles four product legal workflows: launch review, marketing claims review, feature risk assessment and fast "is this a problem?" triage. Its organizing idea is risk calibration. Instead of applying a generic standard, the plugin learns from a company's own launch review history what actually blocks a launch there.

That learning happens on first run, through the cold-start interview:

```
/product-legal:cold-start-interview
```

The interview connects to the company's launch tracker (Jira/Linear) and reads ten past launch reviews. From them it works out what the company blocks and what it waves through, and it builds a risk calibration table. Every other skill in the plugin reads from that table.

Because all the skills depend on one table, an error in it spreads everywhere. The plugin's README puts it bluntly: "The calibration table is the whole thing. If it's wrong, every review is wrong." It advises running setup again whenever the company's risk posture changes, and gives three examples: a new regulator, a new consent decree and a new GC (general counsel).

A calibrated output is still not a legal conclusion. According to the README, every output is a draft for attorney review. The plugin reads the documents, applies the playbook, finds the issues and drafts the memo, while a lawyer reviews, verifies and decides. The README names three safeguards that support this division: citations are tagged by source, privilege markers are applied conservatively so nothing waives by accident, and consequential actions such as filing, sending and executing wait for explicit confirmation.